While reviewing a company forecast, a research associate clicks on a projected cell for a future year and finds a typed-in number where she expected a formula. She wonders whether that is acceptable.

Under the model-integrity standards for Task 2 (Financial Modeling) of the initiating-coverage skill, in Anthropic's anthropics/financial-services repository, it depends on where the number sits. Projections must contain no hardcoded numbers, and the one exception is the Assumptions tab. The skill wants all numbers to flow from assumptions, so that changing an assumption updates the entire model.

Four more integrity standards apply to the same workbook. All formulas must link properly across sheets. There must be no circular references. The balance sheet must balance for all years. Switching among the Bull, Base and Bear scenarios must work properly. A typed-in projection outside the Assumptions tab therefore falls short of the standard.